How does an application direct a Messages API call to the Claude Platform workspace that has Enterprise Frontier Safeguards (EFS)? EFS is in beta and applies per workspace, to all models in it, so the question is really which workspace the call lands in. If an organization has one workspace with EFS in effect and another without, the call is on EFS only when it identifies the first. That identification comes from what is sent with the request: the Developer API key or the workspace ID.